The maintainer of a tool that migrates old test suites to a new framework has ruled out the more expensive Claude models on sight. The tool runs an agent loop over the Claude API, in which the model reads a file, edits it, runs the tests and repeats until they pass. The maintainer assumes that the lowest listed rate gives the lowest bill.

That assumption can be wrong for looped work. A Claude model with a higher sticker price can be the cheaper option overall if it finishes the job in fewer turns, since each extra turn bills more tokens. The comparison to make is cost per completed task. The maintainer should run the same set of migrations on each candidate model, total the spend through to passing tests, and compare cost per migrated file instead of the listed rates.